**Text before a tool call can arrive as an empty `thinking` block**

Text before a tool call is anything Claude writes ahead of a `tool_use` block, and calls to `wait` count. On some Claude models, the API can return that text as a `thinking` block, which is empty at the default `thinking.display` on those models. This matters for async tools, where Claude can report the outcome of one call and then use `wait` for another. Such a report is text before a tool call, so the application might never receive it in a `text` block.